Suppose you have access to an API and want Claude to be able to use it. The way to make that connection is an MCP (Model Context Protocol) server. Such a server is not restricted to a particular kind of API: whichever API you can access, an MCP server can link Claude to it. A company with a meeting-room booking API, for example, could build one so that staff book rooms by asking Claude.